**Can I use the response from a Claude Tag domain delete to record which hosts the entry had?**

No, the response is only a short confirmation. When you delete a domain entry (an allow or block rule in a Bundle) with the Claude Tag API, which is in beta for Claude Enterprise organizations only, you get two fields:

```json
{
  "type": "bundle_domain_deleted",
  "bundle_domain_id": "apr_01Tk7mWb4XcQ9dF2yLs8Vn3e"
}
```

`type` marks the object as a deletion confirmation, and `bundle_domain_id` holds the `apr_` ID of the entry that was removed. In the Anthropic Python SDK, if you assign the result to `deleted`, you read the ID as `deleted.bundle_domain_id`. Hosts aren't included, so retrieve the entry before deleting it if you want to record them.